**Q: I believe claude-tag-plugins is Apache-licensed and still maintained by Anthropic. Can you confirm, and is there any third-party code in it?**

Both points are correct. The `anthropics/claude-tag-plugins` repository is licensed under Apache License 2.0, its maintenance status is active, and Anthropic maintains it. Bug reports and PRs are welcome, and `CONTRIBUTING.md` is the file to read for contributing. There is third-party code in the `claude-tag-data-viz` plugin, which bundles four JavaScript libraries: React, ReactDOM, react-is and Recharts. Those remain under their original MIT licenses, and the repository's `NOTICE` file gives the full attribution and license text.